The scope `delete:compliance_user_data` is the only delete permission among the Compliance API scopes of an Enterprise Admin API key, and it works only while the Compliance API is on. It covers chats, files, projects, project documents, and code artifacts, of which Claude Docs documents are an example. Chat deletion has a gap to watch for: the chat's other artifacts are deleted along with it, but its code artifacts are not.